**The environment key in the claude-quickstarts Vercel demo**

The environment key is the credential used to poll a self-hosted environment's work queue. In the Vercel self-hosted sandbox demo of Anthropic's claude-quickstarts repository, it stays in the Vercel Function. The agent in the Sandbox runs arbitrary bash, so it can read whatever the Sandbox holds. The Sandbox therefore receives the work item's per-session `secret` and nothing else. The sessions token inside that secret is scoped to the one session, which means a leaked token cannot claim another session's work.